# Two Layouts for One Review: Shown to the User and Posted to GitHub

The `review-pr` slash command in the anthropics/claude-cookbooks repository defines two layouts for a pull request (PR) review. One is presented to the user, and the other is used only after the user, asked through the AskUserQuestion tool, confirms posting and selects APPROVE, REQUEST_CHANGES or COMMENT.

| Part | Shown to the user | Posted to GitHub |
|---|---|---|
| "PR Review" heading | Visible | Visible |
| Recommendation (APPROVE, REQUEST_CHANGES or COMMENT) | Visible | Visible |
| Summary | Visible, 1-2 sentences on what the PR does | Visible |
| "Actionable Feedback (N items)" checklist | Listed under its own heading | Collapsed in `<details>` with a `<summary>` line |
| Detailed Review | Subsections for Code Quality, Security, Suggestions and Positive Notes | Collapsed in `<details>` |

The stated reason for wrapping the Detailed Review in a collapsible `<details>` tag is to reduce noise. The posting template applies the same treatment to the checklist:

```markdown
<details>
<summary>Actionable Feedback (N items)</summary>

- [ ] items...

</details>

<details>
<summary>Detailed Review</summary>

[full review content]

</details>
```

Three guidelines accompany the review format. Actionable items carry checkboxes so that authors can track their progress. References should be specific, in file:line form where possible. For Jupyter notebooks, an item points to a code snippet instead of a cell number.